**Why the first content block may not hold the answer**

A response that `claude-opus-5-5` returns from `client.messages.create` in the Anthropic Python SDK can begin with a thinking block, which is a content block whose type is not `"text"`. Code that assumes the answer is first in `response.content` may therefore pick the wrong block. Filtering on `block.type` collects the text wherever it appears.

```python
text = "".join(block.text for block in response.content if block.type == "text")
```

In the Claude Cookbook's document transcription recipe, this expression is the body of a helper called `get_response_text`.